**We'd like reviewers to leave notes on conversations from our own tool, and fix or remove them later. Does the Zoom Revenue Accelerator API handle comments?**

It does, with four operations on two paths:

```
GET    /zra/conversations/{conversationId}/comments
POST   /zra/conversations/{conversationId}/comments
PATCH  /zra/conversations/{conversationId}/comments/{commentId}
DELETE /zra/conversations/{conversationId}/comments/{commentId}
```

On the first path, GET reads a conversation's comments (`getConversationCommentsById`) and POST adds new ones (`addConversationComments`). The second path adds `{commentId}` to single out one comment: PATCH edits it (`editConversationCommentById`) and DELETE removes it (`deleteConversationCommentById`). Editing or deleting therefore needs both the conversation ID and the comment ID. The Zoom plugin's Revenue Accelerator inventory also lists `/iq/` versions of all four, each marked deprecated.